A spoken message to Claude can begin by stating its aim and what is wanted in return. The speaker first announces wanting to "talk through a problem I've been having," then asks Claude to play back "what you're hearing" and to give "a suggestion for the best way to move forward." These spoken opening words are the ones suggested in the "Try speaking out loud" lesson of AI Fluency for Scientists (beta), a Claude Academy course.